**Recovering after a VPN change without restarting**

No app restart is needed when a VPN change, or a sign-in page returned in place of the script, stops the sandbox from getting its proxy auto-configuration (PAC) script at startup. For the script address in the OS proxy settings, Claude Desktop on 3P keeps trying for roughly a minute and tries again as new sandbox commands begin. Commands launched after a success pick the script up. Any script already held from that address stays in place. This is how the app handles a failed download of the sandboxed shell's PAC copy on macOS and Windows.